A nightly sync should never be promised for a live connector that performs none. Live access, with nothing on a schedule, is what Tiers 1 to 3 of the seven-tier access ladder provide. Only Tiers 4 to 7, covering a read-only database view, a Zapier bridge, screen automation and a scheduled export contract, come with a stated cadence. This link between tier and data freshness is set out in `custom-connector`, a skill of the Claude for Manufacturing plugin.